**Q: Our firm has dozens of clients on Ramp. I assume NumbersGame Ramp needs a separate Numbers Game login for each one?**

It doesn't. The NumbersGame Ramp plugin for Claude is built for accounting firms with many clients, and one Numbers Game login covers every client business that the firm connects. The structure to keep in mind is one Ramp entity per company. A single login doesn't remove the client's say, though: each client's Ramp admin approves read-only access on Ramp's own consent screen. Once a client is connected, the firm can read that client's Ramp business in Claude next to the client's QuickBooks Online or Xero books.